**Q: We already handle all the call events from Zoom Smart Embed. What else can show up, and how many event types are there altogether?**

The Smart Embed Event Contract in the partner-built Zoom plugin for Claude lists 12 core emitted event types in total. Seven relate to calls, and the remaining five are:

- `zp-sms-log-event`
- `zp-save-log-event`
- `zp-notes-save-event`
- `zp-contact-search-event`
- `zp-contact-match-event`

By name, these cover SMS logs, saving a log, saving notes, contact search and contact matching. The contract labels the 12 as the core types, and it separately advises that any unknown event type be routed into structured logs instead of causing a hard failure.